# How to run a first Claude Cowork session

Claude Cowork takes an outcome you describe and works through the steps needed to reach it. Along the way Claude may read files, use your connectors, and create documents. You can begin on claude.ai or in Claude Desktop.

These steps apply to accounts where the message box offers **Chat** and **Cowork** as two separate options, which is the legacy setup.

1. Go to claude.ai/new, or open Claude Desktop.
2. Select **Cowork** in the message box. It is the same box you use for an ordinary chat.
3. Write what you want done in everyday language, for example, "Turn these meeting notes into a one-page summary."
4. Send the message, and the session starts.

**Set the approval mode.** Below the message box is a picker for the approval mode, the setting that decides when Claude checks with you before an action such as using a connector. Hover over a mode to read how the menu describes it.

**Add a local folder if the work needs one.** This step requires Claude Desktop. With **Cowork** selected, click **Project or folder** under the message box. Pick a folder from the list, or click **Add folder** at the end of the menu and browse to one. On claude.ai the picker is labeled **Project** and shows your projects instead.